**Is there any case where a platform skips running the ZDR eligibility check on its own customers?**

There is one to know about. Normally a platform that wants to offer zero data retention (ZDR) on Claude to its customers, called end customers, checks their eligibility itself. Some platforms are told by Anthropic that their end customers apply to Anthropic directly. If Anthropic has told you that, you follow a different process, "Let end customers apply for zero data retention," instead of checking eligibility yourself.

The deciding factor is what Anthropic told your company. If you never received that instruction, the self-run eligibility check is the path that applies to you.